**Q: Did I break something? A request that worked this morning now returns "500 Internal Server Error" from the Claude API, and I've been rereading my JSON for twenty minutes.**

You can stop rereading it for now. An HTTP 500 from the Claude API, error type `api_error`, comes from either a temporary Anthropic service issue or a bug in API processing. Malformed JSON or a missing parameter would be reported as a 400 `invalid_request_error`.

A 500 is retryable. Send the request again using exponential backoff, which means waiting longer after each failed attempt. The Anthropic SDKs already do this for 5xx errors, with a default of `max_retries=2`. If the 500s persist after retrying, check status.anthropic.com.